Payhawk is listed as a plugin in the Claude marketplace, at claude.com/marketplace/plugins/payhawk, under the tagline "Ask and act on company spend: cards, invoices, travel". The plugin brings spend management into Claude. A user can put a question in plain language about expenses, corporate cards, balances, budgets, suppliers or subscriptions, and the listing says the user gets a clear answer back.